An internal-tools engineer named Tomás hand-edited the file that lists the MCP servers in his Claude Code plugin. Since then, one of the servers has stopped working, and he wonders whether his edit is to blame.

That file is the plugin's `.mcp.json`. When a server entry in it fails the schema, Claude Code drops that server and records this line in the debug log:

```text
Invalid MCP server config for <server> in <path>
```

To see it, Tomás runs `claude --debug`, which doesn't print to the terminal, and opens `~/.claude/debug/<session-id>.txt`. The line names the dropped server and a path. He can also find the faulty entry without loading the plugin by running `claude plugin validate` in his shell on the plugin directory, which checks `.mcp.json` in v2.1.281 and later.